**`query_cache` in the Claude Cookbook `VectorDB` class**

`query_cache` is a Python dict on the `VectorDB` class, the embedding store in the Claude Cookbook guide "Classification with Claude". It maps query text to that query's embedding. When a search receives a query that is already a key, the stored vector is reused and no new embedding request goes out. The guide relies on a cache because VoyageAI, its embedding provider, limits accounts without an associated credit card to 3 RPM (requests per minute).

```python
if query in self.query_cache:
    query_embedding = self.query_cache[query]
else:
    query_embedding = self.client.embed([query], model="voyage-2").embeddings[0]
    self.query_cache[query] = query_embedding
```